To have Claude plan a dynamic workflow for every substantive task during a Claude Code session, enter `/effort ultracode`. Expect token use to rise, because requests consume more tokens while the setting stays enabled. The setting that this command turns on is named Ultracode, and it is reached through the `/effort` command.